**Q: What does my hook actually get told right before Claude Code compacts? I'd like to know whether the user typed something after `/compact`.**

A PreCompact hook in Claude Code receives the common input fields (such as `session_id`, `transcript_path`, `cwd` and `hook_event_name`) plus two of its own: `trigger` and `custom_instructions`. When `trigger` is `manual`, `custom_instructions` holds whatever the user passed into `/compact`, and it is `null` if they passed nothing. When `trigger` is `auto`, `custom_instructions` is always `null`. A bare `/compact` produces input like this:

```json
{
  "session_id": "abc123",
  "transcript_path": "/Users/.../.claude/projects/.../00893aaf-19fa-41d2-8238-13269b9b3ca0.jsonl",
  "cwd": "/Users/...",
  "hook_event_name": "PreCompact",
  "trigger": "manual",
  "custom_instructions": null
}
```

A `null` value alone doesn't tell you which kind of compaction is running, so read `trigger` for that.